A team moves its in-house coding agent to Claude Fable 5.1. During long refactoring runs, the logs show more turns that read a single file than before. Their billing chatbot, which uses ordinary function calling on the same model, looks unchanged.

The pattern matches known behavior. Claude Fable 5.1 may make fewer parallel tool calls (several calls in one response) than earlier models. The drop shows most in long agent loops where the upcoming reads are implied rather than stated. Custom coding agents, bash and text editor harnesses, and computer use are the typical settings. Standard function calling is not affected, which explains the chatbot.

The fix for the coding agent is prompting: add an instruction telling Claude Fable 5.1 to batch independent tool calls. The chatbot needs no change on this account.